**Showing live progress when the chat lane carries only text**

Tool and data parts cannot travel through version 1 of the Chat SDK web adapter, which handles message text alone. The Chat SDK × Claude Managed Agents quickstart in anthropics/claude-quickstarts therefore shows progress on a separate feed: while a turn runs, the page opens an `EventSource` on `GET /api/activity?conversation=...`, served per thread by `src/app.ts`. It carries retries, `span.model_request_start`, `agent.thinking`, `agent.tool_result` and `agent.tool_use` (with a short input hint). Nothing is stored, so a tab that joins partway through receives just the remainder. The bridge supplies these events through the `TurnHooks.activity` callback.